An operations director at a food processor has two doubts about letting an AI assistant near his company's orders. He worries that it might answer from last week's export, and that it might alter an order before anyone has agreed to it.

The Claude marketplace listing for Infor Industry AI for Claude, a plugin for people who work in Infor M3, speaks to both doubts. It describes the plugin's work as running "all on live M3 data with every change behind an explicit yes."

By the listing's account, the plugin works from the live data in M3, and a change goes through only after an explicit yes has been given. This applies across the work the listing names for buyers, production planners and customer service reps. The plugin requires the M3 connector (M3 BE MCP).